To reach a business's commerce data, the hosted shopping agent from Anthropic's commerce-agents repository speaks MCP over HTTPS and uses a credential drawn from a vault. At the other end of the connection, on infrastructure the business runs, `storefront-mcp-server` sits over a `StorefrontBackend`. The conversation itself travels on a separate path: `user.message` events go from the host app to the agent, and `agent.message` and `agent.custom_tool_use` events come back. Together these two links make up the shopping agent's Managed Agents architecture.